# Pull request: fix the "answered by" badge for Claude Fable 5.2 chats

**Problem.** Our chat UI calls `claude-fable-5-2` (Claude Fable 5.2) through the Claude API TypeScript SDK with the beta `fallbacks` parameter, which re-runs a declined request on another model in the same call. The badge that names the answering model had two bugs.

1. It appeared only when `response.content` held a `fallback` block. Those blocks mark switch points, one for each model that ran and declined during the current turn. Sticky turns, where a fallback serves the turn without such a marker, carry none, so the badge was missing on them.
2. It appeared when nobody had answered. A fallback model can refuse as well, and then the final `stop_reason` is `"refusal"`, meaning the entire chain declined.

**Change.** The badge now depends on a `fallback_message` entry in `response.usage.iterations`, which does cover sticky turns, combined with a test of `stop_reason`.

```typescript
const fallbackRan = (response.usage.iterations ?? []).some(
  (entry) => entry.type === "fallback_message",
);
if (fallbackRan && response.stop_reason !== "refusal") {
  console.log(`Served by ${response.model}`);
}
```

The `fallback` blocks remain in use for what they do record, the handoff from one model to the next:

```typescript
for (const block of response.content) {
  if (block.type === "fallback") {
    console.log(`${block.from.model} declined; ${block.to.model} continued`);
  }
}
```

**Also in this PR.** `betas` changes from `server-side-fallback-2026-06-01` to `server-side-fallback-2026-07-01`. Both values accept our current array form, but we plan to try the scalar `fallbacks: "default"`, which needs the `-2026-07-01` value. Reviewers should check the string closely, since any other `server-side-fallback-*` value returns a 400.